# Design note: modeling `BetaGoogleManagedDataControls` in a dashboard

**Context.** An internal dashboard shows each user profile's encryption key and storage bucket settings for Claude on Google Cloud's Agent Platform. Its data comes from the Claude API's beta endpoint `GET /v1/user_profiles/{user_profile_id}/providers/google/data_controls`.

**Record shape.** The stored record mirrors the response's top-level fields: `type` (always `google_managed_data_controls`), `bucket_label_value`, `cmek`, `storage`, `updated_at` and `user_profile_id`. Records are keyed by `user_profile_id`, the `uprof_...` ID of the profile that owns the controls.

**Disabled controls keep their retired lists.** The parser does not discard a control whose `type` is `disabled`. A disabled `cmek` (customer-managed encryption key) control can still list `retired_keys`, as in this example:

```json
{
  "retired_keys": [
    {
      "expires_at": "2026-09-29T09:14:03Z",
      "external_key_id": "ekey_01SDCCSbTxrXDpWc1phhtcfK",
      "region": "us"
    }
  ],
  "type": "disabled"
}
```

Likewise, a disabled `storage` (customer-owned storage) control has a `retired_buckets` array, and the dashboard accepts an empty one.

**Active storage regions show three fields.** A region with storage status `active` has a configured Cloud Storage bucket that passed verification and that the region applies. Its row displays `effective_bucket`, `failed_checks` and `validated_at` from the `BetaGoogleManagedStorageRegionActive` object.

**`updated_at` is displayed but never used as a cache key.** This RFC 3339 timestamp moves when an update changes a control or when a region's status changes. It stays the same when a retired entry is removed, when only `last_checked_at` changes, and when a region enters or leaves `suspended`. Two responses with the same `updated_at` can therefore differ, so each refresh replaces the whole record.